A recipe-site importer written in Go prints the agent's full answer and then never moves on to saving it. The developer wrote `break` in the case that handles the session going idle, yet the program goes back to waiting for more events.

A bare `break` inside a Go `switch` leaves only the switch. A Claude Managed Agents stream loop nests a type switch on the event inside `for stream.Next()`, so the loop carries a label such as `events:`, and `break events` exits the whole loop:

```go
stream := client.Beta.Sessions.Events.StreamEvents(ctx, session.ID, anthropic.BetaSessionEventStreamParams{})
defer stream.Close()

// send the user message here

events:
for stream.Next() {
    switch event := stream.Current().AsAny().(type) {
    case anthropic.BetaManagedAgentsSessionStatusIdleEvent:
        if event.StopReason.Type != "requires_action" {
            break events
        }
    case anthropic.BetaManagedAgentsSessionStatusTerminatedEvent:
        break events
    }
}
```

Both exits in this Go SDK beta code use the label: idle for any reason other than `requires_action` (waiting on the application), and session termination.